`data["results"]["channels"][0]["alternatives"][0]["transcript"]` is the path to the plain transcript text in Deepgram's JSON output, as used by the Claude Cookbook's Deepgram notebook (Python, published April 10, 2024). The variable `data` comes from loading the saved file with `json.load`. The expression takes the first channel under `results`, then the first alternative of that channel, and reads its `transcript` field.

```python
import json

with open(transcription_file) as file:
    data = json.load(file)
    result = data["results"]["channels"][0]["alternatives"][0]["transcript"]
```

In the notebook, `transcription_file` refers to `transcript.json`.